**Surely quitting Claude Code cancels whatever job my remote MCP server was running for it?**

It doesn't. An MCP task is a long job, such as a build or report export, that the MCP server runs itself. If that server is remote and you exit Claude Code without backgrounding the session, the task goes on running. You have two ways to handle it. If you don't want the job to continue, stop it in `/tasks` before you exit by selecting it and pressing `x`. If you do want the result, resume that same session later. This applies to remote servers only; a stdio server's process stops when Claude Code exits.